Roboflow is a plugin listed in the Claude marketplace at claude.com/marketplace/plugins/roboflow. Its tagline reads "Build, search, and run computer vision with Roboflow." The plugin connects an AI agent, such as Claude, to Roboflow, and its page carries an "Add to Claude" button along with a description and a list of tool names.